**Normalizing `file_path` in a PreToolUse hook**

`tool_input.file_path` in Claude Code `PreToolUse` hook input is absolute and uses backslashes on Windows, so a hook should normalize separators before comparing. In a Bash script file:

```bash
FILE_PATH="${FILE_PATH//\\//}"
```

In Python:

```python
file_path.replace("\\", "/")
```

Each form turns backslashes into forward slashes. After that step, match a path segment such as `/src/`. Don't anchor the pattern with `^`, because the path is absolute.